A word limit in the prompt kept Claude Opus 5.5's replies at a similar size in Anthropic's test. The instruction was "Give a recommendation in under 200 words," and the visible text measured about 400–480 tokens across all five levels tried. Output token counts still differed from level to level, and thinking accounted for that difference. The setting that Anthropic varied, from `low` through `max`, was the Claude API's effort.